Back from a long field season, a marine biologist named Keiko opens Claude Desktop and finds that the buttons for saving her old phone-to-computer chats are gone. She assumes everything was erased.

Her files from Dispatch, the retired limited beta feature in Claude Cowork, are still on the computer. After the "Copy to project" and "Download files" options are removed, the files stay there, but Claude Desktop can no longer copy or download them. She has to find them herself in the `local-agent-mode-sessions` folder:

- macOS: open `~/Library/Application Support/Claude`, then `local-agent-mode-sessions`.
- Linux: open `~/.config/Claude`, then `local-agent-mode-sessions`.
- Windows: search for `local-agent-mode-sessions`.

Keiko should copy the files out instead of moving or deleting them. Her list of scheduled tasks usually isn't in this folder.